**Q: Two annoyances in Claude voice mode: it mishears me, and it cuts in before I'm done. Fixes?**

For the recognition problem, find a reasonably quiet spot or use push-to-talk mode, where you hold a button while speaking and release it when you finish. Confirm that your device grants Claude microphone permission, and talk clearly at a normal pace.

For the interruptions, try leaving shorter gaps between thoughts, since the default hands-free mode responds to natural pauses in your speech. Push-to-talk helps here too because you decide when Claude listens. Moving away from noise is also worth doing if you can, as background sound can sometimes trigger false interruptions.